Deprecated, in the Model Context Protocol (MCP) feature lifecycle, describes a feature that is still in the specification but is scheduled for removal. Its migration path is documented, which may be an explicit statement that none is required. New implementations should not adopt a Deprecated feature, and existing implementations should migrate before the feature's earliest removal date.